An IT administrator searches Organization settings > Artifacts in Claude for an old onboarding checklist made by a former employee. Coworkers can still open it, yet it's missing from Published artifacts.

The checklist is a legacy artifact, the kind made in a chat and shared on Team and Enterprise plans with "Share & copy link." Legacy artifacts aren't listed under Published artifacts. Only the creator can unshare one, and it can't be transferred to someone else.

With the creator gone, the administrator has up to two routes. The organization can add that person back with the same email address so that they can unshare it. On Enterprise plans, it can instead permanently delete the chat the artifact was made in through the Compliance API. A Team organization has only the first of these routes.